Lucia, a finance analyst supporting an engineering department, has access to the Prometheus instance that collects Claude Code telemetry. She needs three totals: money spent, tokens sent in, and tokens generated. She doesn't know what to type into a query.

The example script `fetch-claude-metrics.sh` in the Claude Code ROI guide (anthropics/claude-code-monitoring-guide) uses three Prometheus queries that give her those numbers:

```
sum(claude_code_cost_usage_USD_total)
sum(claude_code_token_usage_tokens_total{type="input"})
sum(claude_code_token_usage_tokens_total{type="output"})
```

The first returns total cost. The other two read the same token metric, `claude_code_token_usage_tokens_total`, and differ only in the `type` label: `"input"` for input tokens and `"output"` for output tokens. In the script, the results are stored as `TOTAL_COST`, `INPUT_TOKENS` and `OUTPUT_TOKENS`. Because each query sits inside a double-quoted `curl` URL there, the label quotes are escaped, as in `{type=\"input\"}`.